A new Pixeltable project for a knowledge base, a chat agent, audio transcription, or video search can start from a template, and templates for further project types exist as well. The Pixeltable plugin, listed in the Claude marketplace on claude.com, generates such a project when the user types its scaffolding slash command:

```
/scaffold
```